A biotech group's lab unit has just had Claude Platform's Compliance API turned on for its own organization, while the parent's stays off. The unit is a linked Claude Console organization with Enterprise Frontier Safeguards. Its developer pulls last quarter's key from the secrets store and gets a 400 `invalid_request_error` whose `error.details.error_code` is `api_key_not_restricted_to_organization`:

```text
The Compliance API is on for this organization and off for its parent organization, and this key is not restricted to this organization. Create a new key restricted to this organization.
```

Timing explains it. The key was created before the Compliance API turned on for that organization alone, and such a key can cover every organization under the parent. The developer creates a new Console Admin API key in the lab's organization, which is restricted to that organization, and resends the request.